# Design note: what goes at the top of a Claude API latency summary

A summary of latency work on a Claude API application has to let its reader make a spending decision. Three design choices follow from that purpose.

**Two results share the first row.** A lever is any change that might shorten the wait, and a paid lever is one that raises the bill. Whenever a paid lever was measured, the summary opens with the best configuration at no more than today's cost beside the best configuration within the agreed cost limit. Each shows seconds, quality, cost per task and the number of runs behind it. The rejected layout put the quickest, most expensive configuration alone at the top. That layout is a known failure, because the reader can no longer see how much of the gain came from the changes that added nothing to the bill. With both results visible, the gap between them is what the extra dollars buy.

**Cost and quality are separate columns.** A mark of "adds no cost" belongs under cost, since it describes dollars only. It carries no information about whether Claude still returns the same answers after the change. The quality column is filled from the project's eval, the test set that scores answer quality. If the project has no eval, timings are labeled "quality not checked" and the changes remain proposals.

**The options list is short.** A long catalogue of possible speed-ups looks thorough but buries the few items that could alter the choice. Padding of this kind counts as a failure, so the list holds only the handful of options that bear on the decision in front of the reader.